Between reading a document from a Claude Managed Agents (beta) memory store and writing a revised version back, the stored text may have changed. To have the API reject the write in that case, the caller states which content it expects as a SHA-256 hash. A mismatch produces status `409` and the error `memory_precondition_failed_error`. The check is optional, is accepted only on UpdateMemory (the operation that changes a memory by its `mem_...` ID), and is passed as `precondition`:

```json
{"type": "content_sha256", "content_sha256": "..."}
```